# How to reclaim Ctrl+X as a single key in Claude Code

Claude Code uses `ctrl+x` as the prefix (first keystroke) of many default chords, which are multi-keystroke shortcuts. The prefix becomes available as a standalone binding only after every chord on it is unbound.

1. Run `/keybindings` to open `~/.claude/keybindings.json`.
2. Set each `ctrl+x` chord to `null`, the value that unbinds a default shortcut or chord. Do so in the block for the context that defines it, since a chord in any active context keeps the prefix reserved.
3. Bind `ctrl+x` itself, here to `chat:newline`.

```json
{
  "bindings": [
    { "context": "Task", "bindings": { "ctrl+x ctrl+b": null } },
    { "context": "PermissionPrompt", "bindings": {
      "ctrl+x r": null, "ctrl+x ctrl+r": null,
      "ctrl+x y": null, "ctrl+x o": null } },
    { "context": "DiffPanel", "bindings": { "ctrl+x b": null } },
    { "context": "Pane", "bindings": {
      "ctrl+x left": null, "ctrl+x right": null,
      "ctrl+x up": null, "ctrl+x down": null, "ctrl+x x": null } },
    { "context": "PaneField", "bindings": { "ctrl+x x": null } },
    { "context": "Chat", "bindings": {
      "ctrl+x ctrl+k": null, "ctrl+x ctrl+e": null,
      "ctrl+x enter": null, "ctrl+x ctrl+a": null,
      "ctrl+x ctrl+s": null, "ctrl+x tab": null,
      "ctrl+x ctrl+=": null, "ctrl+x ctrl+-": null,
      "ctrl+x ctrl+_": null, "ctrl+x =": null, "ctrl+x -": null,
      "ctrl+x": "chat:newline" } }
  ]
}
```

Skipping any chord leaves Ctrl+X entering chord-wait mode for the bindings that remain. Note that `ctrl+x x` is defined twice, in `Pane` and in `PaneField`, so it gets a `null` in both blocks.

Several of these defaults depend on the version. In `Chat`, `ctrl+x enter` needs v2.1.247 or later, `ctrl+x ctrl+a` and `ctrl+x tab` need v2.1.260 or later, and `ctrl+x ctrl+s` needs v2.1.275 or later. The `DiffPanel` chord needs v2.1.260 or later. In `PermissionPrompt`, `ctrl+x r` exists from v2.1.335, `ctrl+x ctrl+r` from v2.1.337, and `ctrl+x y` and `ctrl+x o` from v2.1.345.